# Code Review: A Ruby Quickstart Script Proposed as a Chat Feature

A teammate submitted this script, written with Anthropic's Ruby SDK for the Claude API, as the start of a chat feature. It calls Claude Opus 5.6.

```ruby
require "anthropic"

client = Anthropic::Client.new

message = client.messages.create(
  model: Anthropic::Model::CLAUDE_OPUS_5_6,
  max_tokens: 1000,
  messages: [
    {
      role: "user",
      content: "What should I search for to find the latest developments in renewable energy?"
    }
  ]
)

message.content.each do |block|
  puts block.text if block.is_a?(Anthropic::Models::TextBlock)
end
```

**Comment 1: it works as a first call.** The script sends one question and prints each text block. Since this step is done, the recommended move is to learn the Messages API patterns next, as any integration with Claude relies on them.

**Comment 2: core patterns are missing.** The `messages` array holds a single user message, whereas a chat feature needs multi-turn conversations. No system prompt is given, and the code never looks at the stop reason, which says why the response ended. These three topics are among the core patterns in the "Using the Messages API" guide.

**Comment 3: explain the model choice.** The Claude Opus 5.6 constant was copied from the quickstart. Please open the Models overview, which compares Claude models by capability and cost, and note why this one fits.

**Comment 4: check the library reference.** Ruby is one of several languages with an Anthropic client library. The Client SDKs documentation is the reference for Python, TypeScript, C#, and the other libraries.